A platform engineer builds a usage dashboard for Claude in Excel and PowerPoint. She has pointed the add-ins at her company's OpenTelemetry collector, and traces arrive, but the metrics panel stays empty. She starts checking firewall rules.

Nothing is blocked. Claude for M365 does not send metrics to custom collectors at all: the counters in the `office_agent.*` namespace go to Anthropic only. Exactly one counter also appears in the spans, the trace records her collector does receive, and that is token usage. It arrives as a span event named `office_agent.token.usage`. To chart token consumption, she reads that event from the spans in her trace data instead of waiting for a metrics feed. The other counters have no copy in the spans. Custom collectors are available to Claude Enterprise organizations and to direct-provider deployments on Amazon Bedrock, Google Cloud Vertex AI, Microsoft Foundry, or an LLM gateway.